**Per-directory CLAUDE.md files at scale**

Per-directory CLAUDE.md files give Claude Code the conventions for each area of a repository, but they can become hard to govern as the codebase grows. Conventions drift, files go stale, and no one owns the root. The remedy is to move conventions and reference content out of always-loaded CLAUDE.md into mechanisms that load on demand: skills, plugins, and MCP servers. This job typically falls to the team maintaining the repository's Claude Code setup.